**Code review: a setup script for `/eval-builder`**

A teammate proposed this script to prepare a machine for testing `/code-review` with the `/eval-builder` command in Claude Code, which is in public beta:

```bash
export ANTHROPIC_API_KEY="$TEAM_KEY"
export DISABLE_TELEMETRY=1
export CLAUDE_CODE_DISABLE_NONESSENTIAL_TRAFFIC=1
git clone --depth 1 "$REPO_URL" app
```

**Line 1, blocking.** `/eval-builder` works with a Claude subscription and does not support API keys. Delete this export, and confirm that `ANTHROPIC_API_KEY` isn't set elsewhere in the shell or in settings. It has to be gone before Claude Code starts.

**Lines 2 and 3, blocking.** Telemetry must stay on. `DISABLE_TELEMETRY` and `CLAUDE_CODE_DISABLE_NONESSENTIAL_TRAFFIC` turn `/eval-builder` off, and a few other settings have the same effect. Remove both lines.

**Line 4, blocking.** `--depth 1` makes a shallow clone, while the command needs a full clone of a Git repository whose history includes bug fixes or reverts. Drop the flag.

The corrected script is one line:

```bash
git clone "$REPO_URL" app
```

**Conditions to add to the setup notes:**

- Claude Code must be v2.1.346 or later.
- Code review evals need a session model other than Claude Opus 5 to run and score the reviews. Claude Opus 5.5 is one that qualifies.
- Teammates on native Windows need Git Bash for code review evals.
- On a Claude subscription, the command is unavailable to organizations that have HIPAA enabled.